A university lab technician, Tomasz, wrote a small Windows console program to join seminar calls. It starts Zoom sign-in without an error, then sits there until his timeout expires. He can't tell whether Zoom ever answered.

The Zoom plugin's Windows Meeting SDK authentication guide advises confirming that the authentication callback fires by logging on the very first line of `onAuthenticationReturn`:

```cpp
void onAuthenticationReturn(AuthResult ret) override {
    std::cout << "*** CALLBACK RECEIVED ***" << std::endl;  // First line!
    // ... rest of code ...
}
```

If "CALLBACK RECEIVED" never appears, the guide's diagnosis is that the app needs a Windows message loop. Its own waiting code processes messages like this:

```cpp
MSG msg;
while (PeekMessage(&msg, NULL, 0, 0, PM_REMOVE)) {
    TranslateMessage(&msg);
    DispatchMessage(&msg);
}
```